**On a very long job I want Claude to keep going without leaving half-built pieces everywhere. What do I tell it?**

Ask for full use of context, with one safeguard about uncommitted work. This sample prompt does both:

```text
This is a very long task, so it may be beneficial to plan out your work clearly. It's
encouraged to spend your entire output context working on the task - just make sure you
don't run out of context with significant uncommitted work. Continue working
systematically until you have completed this task.
```

To deal with the half-built pieces, also tell Claude explicitly to finish components efficiently before moving on, to keep track of its progress, and to focus on incremental work.